**Same conversations, last kept state: a fair before-and-after**

Once `prefix_diff.py` finds no edits left between the requests where each conversation first broke, a developer can test the overall effect on preserved thinking, the Claude API check that invalidates `thinking` blocks after history edits on models such as Claude Mythos 5.1 and Opus 5.5+. Replay the very set of conversations used earlier, then see what share of them break and at which turn the first break arrives. Set both against the most recent state that was kept. The tool for this re-run is the replay probe, and the conversation set is the slice.